An engineer at a large manufacturer is wiring Claude Opus 5.6 on Amazon Bedrock into an internal assistant for maintenance manuals. A colleague mentions that the company might be able to run the model with nothing stored, and the engineer starts drafting a ticket to create a storage bucket, guessing that one is a prerequisite.

The ticket isn't needed. A customer eligible for Enterprise Frontier Safeguards on Amazon Bedrock can qualify for zero data retention on its own use of Claude Opus 5.6, and no Amazon S3 bucket is required for that.

Eligibility alone shouldn't be treated as proof, though. Before relying on it, the engineer confirms with AWS that zero data retention is on for the account. If the company already has a bucket connected, the engineer also asks AWS whether that bucket receives this model's data. The Cyber Verification Program is a different case, with its own requirements.